# The `BetaOrganizationInvite` object

When the Claude API's beta Create Invite endpoint (`POST /v1/organizations/invites`) succeeds, it answers with a `BetaOrganizationInvite`, an object that describes the invitation. It has ten fields, which fall into four groups.

**Identity.** `type` is the constant `"invite"`. `id` is the invite's identifier, for example `invite_015gWxCN9Hfg2QhZwTK7Mdeu`, and `email` is the address of the person being invited.

**Access.** `role` is a `BetaOrganizationRole`, the user's organization role. Its possible values are `admin`, `billing`, `claude_code_user`, `developer`, `managed`, `membership_admin`, `owner`, `primary_owner` and `user`. That list is longer than the five roles that the request's `role` parameter takes, so a parser written from the input values alone is too narrow. `rbac_group_ids` applies to Claude Enterprise organizations: it lists the RBAC (role-based access control) groups recorded on the invite, to be assigned at acceptance, and it is the empty array `[]` when there are none.

**Lifecycle.** `status` gives the invite's state. Three fields hold RFC 3339 datetime strings: `invited_at` marks creation, `expires_at` marks expiry, and `accepted_at` marks acceptance. Of the three, only `accepted_at` can be null.

**Origin.** `created_by` names the sender, which may be a User, a service account, an API key or Anthropic. A person appears in this form:

```json
"created_by": {
  "type": "user_actor",
  "user_id": "user_01WxYzAbCdEfGhJkMnPqRsTu"
}
```

An API key appears with `type` set to `"api_actor"` and an `api_key_id`. Separate actor objects exist for service accounts, Admin API keys and Anthropic, and the field is null if the sender isn't recorded.